A QA analyst has a script that inspects code after each change in Claude Code. When things look fine she only wants a note on record, and when the script finds a problem she wants Claude to hear about it.

She needs a PostToolUse hook. According to the plugin-dev hook-development skill, this hook executes after a tool completes and is used to react to results, provide feedback or log. The exit code decides where the output goes. With exit code 0, stdout is shown in the transcript. With exit code 2, stderr is fed back to Claude. A `systemMessage` is included in context. Her script should therefore print its note to stdout and exit 0 on a clean result, and write the problem to stderr and exit 2 otherwise.